An outdoor event company wants its staff assistant, built on Claude, to answer questions like whether it is raining in Denver right now. Lucas, the developer, has access to a weather API but is unsure how the pieces connect.

Tool use connects them, by giving Claude a structured way to ask his application for current data. Lucas includes details in the prompt about how to retrieve weather data. Claude recognizes that it needs current information and requests weather data for the specific location, Denver. His server then calls the weather API to get real-time conditions and sends that data back to Claude. Finally, Claude combines the fresh weather data with the staff member's question and gives an accurate, current answer. The API call happens on Lucas's server; Claude requests the data and writes the response.